When an agent changes its memory inside a container you host, the change does not stay local: it syncs back to Anthropic. The files in your container are session copies, because Anthropic is the party that stores the contents of attached memory stores. An agent's skills are likewise kept by Anthropic and copied in for the session. This is how Claude Managed Agents handles skills and memory stores in environments with `config.type: "self_hosted"`.